# Four clocks that a Bedrock EFS platform watches

A platform that offers Enterprise Frontier Safeguards (EFS) to end customers on Amazon Bedrock works against several time spans. EFS keeps retained prompts and responses in a customer-controlled bucket, and each end customer has a Bedrock project linked to a user profile.

| Span | Trigger | Action |
| --- | --- | --- |
| A few minutes | `aws bedrock put-project-data-retention-storage` returns `ConflictException` | Retry, since Anthropic's approval is still on its way to AWS. |
| 24 hours | A key or bucket becomes unavailable | Restore access. |
| 7 calendar days | A Case file arrives under `review-cases/` | Save a response. |
| 30 days | A user profile is changed | Make no second change in that period. |

**24 hours.** Past this point, the end customers who rely on that bucket and key can lose access to the models that EFS covers.

**7 calendar days.** A Safety Case is raised when automated review finds possible misuse, and its file lists the flagged transcripts. The holder of the bucket reads them, investigates, and writes `review-responses/CASE_ID.json`, substituting the Case's ID. If Cases sit unanswered and Anthropic can't reach the platform, that end customer might lose access to the covered models. The platform's Anthropic account team is the place to ask for it back.

**30 days.** A profile shouldn't change at all. When it must, the change means onboarding again with a new profile and a new project, because a linked project can't move to another profile.

Two continuing duties sit beside the clocks: tracking each end customer's approval status, and using the newest eligibility list for new end customers.